A progress update on Claude Opus 5.6 arrives as a `thinking` block, and its role is to hold text from between tool calls. Messages API code treats it like any other thinking block when sending the conversation back: it must be included, in the position where it first appeared. Empty thinking blocks follow the same rule and can't be filtered out of the history.